**New to this. My images and PDFs are hosted online, so can I just give Claude on Bedrock a link? Or upload them once and reference them later?**

Neither approach works on Amazon Bedrock's `bedrock-runtime` endpoint (the `InvokeModel` and `Converse` APIs). URL sources for images and documents are unsupported there, and so is the Files API. Code that depends on either input source will need a different way to supply the content on this endpoint. The limit concerns those two input sources rather than PDFs as such: PDF support is available on Bedrock through both the Converse API and the InvokeModel API.